A vendor of lab-equipment booking software is onboarding a university department. The department's IT lead, who is the organization Owner in Claude, wants to set the tool up for the whole organization without copying a server address out of a PDF.

The vendor's MCP server isn't in Anthropic's directory, so it is added by URL as a custom connector. An install link prefills that form, and organization Owners can use the same parameters on the admin path to prefill the org-wide connector dialog:

```text
https://claude.ai/admin-settings/connectors?modal=add-custom-connector&connectorName=NAME&connectorUrl=ENCODED_URL
```

The path is `admin-settings/connectors` in place of the `customize/connectors` path of the ordinary install link. `modal` must be `add-custom-connector`, `connectorName` is the display name, and `connectorUrl` is the percent-encoded server URL. The vendor sends this link to the Owner. Like any install link, it only prefills the form and doesn't bypass review.